Which extra paperwork a claim needs depends on its type in one made-up auto claims rulebook: a third-party liability claim calls for the claimant's demand letter or itemized damages, while a glass claim calls for a damage photo, a VIN photo and a vendor invoice. Similar lists cover uninsured/underinsured motorist, personal injury protection and rental claims, and standards for recorded statements and sworn Proof of Loss follow them. All of this belongs to the claim intake part of the sample Acme Insurance manual, found in the claude-cookbooks repository at `cost_optimization/assets/policy_manual.md`.